**Where in the Claude Console is the AWS connection flow?**

*Can't find it. Got my STS issuer URL copied and nowhere to paste it.*

Go to the Workload identity page at `platform.claude.com/keys/workload-identity`. Click **Connect workload**, then select the **AWS** tile. That opens a wizard for Workload Identity Federation, which walks you through three things and creates the resources for you: registering the federation issuer, creating a service account, and creating a federation rule. Your `https://<uuid>.tokens.sts.global.api.aws` URL belongs in the issuer step. For the rule, have the workload's IAM role ARN and the audience ready. You need permission to create all three resource types in the Claude Console for your Anthropic organization.